`~~HRIS` is the placeholder that the policy-lookup skill in Anthropic's human-resources plugin uses for a connected HRIS, the company's HR information system. If that connector is available, the skill tells Claude to pull details specific to the employee. The examples it names are the person's PTO (paid time off) balance, benefits elections and enrollment status.